**Who asked and who approved**

To learn which member submitted a spend limit increase request and who granted it, read `actor` and `resolved_by` in the response from the Claude API's Approve Spend Limit Increase Request endpoint. When either one is a person, the object has a `user_id` of the form `user_...`, plus `name`, `email_address` and `deleted`. Note that `resolved_by` can instead be a scoped Admin API key acting for the organization. The user variant is marked `"type": "user_actor"`.